**Q: Our Python Agent SDK service builds prompts that contain text the end user never typed. How do we get them delivered exactly as written, and can we do it for only some turns?**

For every prompt, set `verbatim_prompts=True` in `ClaudeAgentOptions` (default `False`). The SDK then sends each user message with its `client_composed` field set to `True`, and the prompt is delivered as written.

For only some turns, leave the option off and put `"client_composed": True` on the individual streamed messages. Combining the two approaches doesn't work, since the SDK overwrites any `client_composed` value you set while `verbatim_prompts` is on.

The option requires Python Agent SDK 0.2.158 or later and Claude Code v2.1.248 or later. The CLI bundled with those SDK versions meets the Claude Code requirement.